A developer named Kenji works on a small team whose members live in Osaka, Toronto and Berlin. During a planning call, a teammate asks whether Anthropic looks only at European rules when deciding how to treat privacy, since GDPR (the General Data Protection Regulation) is the law everyone mentions. Kenji offers to find out what Anthropic itself says.

The scope Anthropic describes is wider than one region. In approaching data privacy and security, it assesses privacy laws and regulations worldwide, and it weighs them together with its customers' needs. Kenji can report both inputs to the team: global privacy law and what customers require. If a teammate wants to know how personal data is actually handled, Anthropic explains that in its Privacy Policy, Data Processing Addendum, and Help Center articles.